Migration to Claude Managed Agents (beta) from a Messages API loop takes four jobs out of your code:

1. Maintaining conversation history, which the session now stores server-side.
2. Running built-in tool calls, which execute automatically in the sandbox.
3. Provisioning a sandbox for agent-generated code, which the session supplies.
4. Deciding when the loop is finished, which the session reports with `session.status_idle`.

Custom tools are not on this list. Your client still handles them through `agent.custom_tool_use` events.